# Help desk log: approval prompts that return or vanish in Claude Desktop on 3P

All four tickets involve tools of remote MCP servers that plugins provide. **Allow for all tasks** is the prompt button in the Claude tab that saves a user's approval of such a tool on the device.

**Ticket 1: "I approved this tool for all tasks, and Claude asks again."**
The administrator had set `"ask"` on the tool. Administrator settings outrank saved approvals, so with `"ask"` or `"blocked"` on a tool Claude doesn't use the user's approval.

**Ticket 2: "The Allow for all tasks button is gone."**
`mcpPersistentAlwaysAllowEnabled` was set to `false`. In that state the prompt doesn't offer the button, and Claude also stops using approvals that were saved earlier.

**Ticket 3, from an administrator: "I lifted the setting, and Claude stopped asking users for tools they approved long ago."**
The setting only suspended those approvals. Administrator settings never delete them, and Claude uses each saved approval again once the setting is lifted. Users can remove their own approvals under **Plugins**, on the plugin's page.

**Ticket 4: "The tool is set to `"allow"`, but I get a prompt since this morning."**
The plugin server lists had been edited in the Enterprise Admin Console that morning. When a tool's policy or those lists change from the Enterprise Admin Console or a bootstrap server, the prompt can reappear until the app restarts, and a tool set to `"allow"` is not exempt. The user was asked to restart Claude Desktop.